**Q: What files does the intake stage of the prior auth skill leave behind?**

Two. Subskill 1, Intake & Assessment, of the Prior Authorization Review skill in the anthropics/healthcare GitHub repository creates `waypoints/assessment.json` and `outputs/audit_justification.md`. The JSON file is the consolidated assessment: request details, extracted clinical data, the matched coverage policy, the evaluation of each criterion and the recommendation. The Markdown file is a detailed medical necessity justification for audit, written to be human-readable. It is generated in Step 5b, while the JSON file is written later, in Step 8. Both paths are listed in the completion summary shown at the end of the subskill.